**Q: A colleague insists that the Managed Agents work poller never sends stop signals unless you opt in. True?**

It's the other way around. The work poller, the SDK helper that polls a self-hosted environment's queue and gives your loop each claimed session, has `auto_stop` on by default. The option is `autoStop` in TypeScript and `AutoStop` in Go, and its default is `true` (`True` in Python). Once your loop body finishes with a work item, the poller posts the stop signal for it.

You opt out in two cases. One is a loop that calls `handle_item()`, which posts the stop itself. The other is a loop that launches a sandbox for the item and moves on, leaving the stop to the worker inside. Claude Managed Agents is in beta (`managed-agents-2026-04-01`).